**`validate-store` and its `-config` flag**

`validate-store` is a `cma-server` command that exercises the secret manager setup of a self-hosted Claude Managed Agents server. Its `-config` flag takes the server's settings file:

```bash
./cma-server validate-store -config /etc/cma-server/config.yaml
```

Under the prefix reserved for the server, the command creates a test secret, reads it and deletes it. It does all of this without starting the server. A successful run prints a last line that says `pass`, and the exit code is `0`.